Direct calls to `kms:Decrypt` or `kms:GenerateDataKey` on the bucket's key fall outside what the review, transcripts and verify roles are granted in a customer-held Amazon S3 setup for Enterprise Frontier Safeguards (EFS) on Claude Platform. Each role gets those two actions only by way of S3, and only S3 in the region where the CloudFormation stack runs. The restriction is a `StringEquals` test that compares the value `s3.${AWS::Region}.${AWS::URLSuffix}` with the condition key `kms:ViaService`.